Some assistant content in a local session was handed in by the client as prior conversation history, so the Claude Compliance API can show what the model received but cannot verify who wrote it. Other transcript entries were sent by neither party, because the local session messages endpoint created them as markers. Neither case proves that a client altered anything, since ordinary request or client processing can also cause them. In the message's `provenance`, the first case has type `client_asserted`, never used on user-role messages, and the second has type `synthetic_marker`.